**Does a memory edit in a self-hosted sandbox reach the store right away?**

*I assumed the agent had a special memory tool that writes straight to the store. Is that how self-hosted Managed Agents works?*

No on both counts. In a self-hosted Claude Managed Agents (beta) sandbox, the worker opens the memory store directories to the regular file tools, so the agent handles memories with the same tools it uses in its working directory.

A `write` or `edit` call changes just the copy on local disk. The store receives the change when your worker performs its next sync. Every such sync goes in both directions: memories that changed in the store get written to disk, and files the agent changed get uploaded.